# Lab Exercise: Print a Parent Span and an Anthropic TypeScript SDK Span

**Goal.** See on the console that an OpenTelemetry span (a timed record of an operation) from your code encloses the span that `@anthropic-ai/sdk` creates.

**Step 1: send spans to the console.** Put this at the top of the program, since the tracer provider has to be in place before the first call you want traced.

```typescript
import Anthropic from "@anthropic-ai/sdk";
import { context, trace } from "@opentelemetry/api";
import { AsyncLocalStorageContextManager } from "@opentelemetry/context-async-hooks";
import {
  ConsoleSpanExporter,
  SimpleSpanProcessor,
  TracerProvider,
} from "@opentelemetry/sdk-trace";

const provider = new TracerProvider({
  spanProcessors: [new SimpleSpanProcessor({ exporter: new ConsoleSpanExporter() })],
});
trace.setGlobalTracerProvider(provider);
```

**Step 2: enable nesting.** The context manager is the piece that lets SDK spans attach beneath yours.

```typescript
context.setGlobalContextManager(new AsyncLocalStorageContextManager());
```

**Step 3: register a propagator** with `propagation.setGlobalPropagator(...)`, importing `propagation` from `@opentelemetry/api`. The SDK needs it to send the `traceparent` and `baggage` headers, and step 1 did not provide one.

**Step 4: call the SDK inside your span.** This call uses the beta sessions interface, and `session` stands for a session you already have.

```typescript
const client = new Anthropic();
const tracer = trace.getTracer("my-service");

await tracer.startActiveSpan("summarize_issues", async (span) => {
  try {
    await client.beta.sessions.events.send(session.id, {
      events: [{ type: "user.message", content: [{ type: "text", text: "Summarize the open issues" }] }],
    });
  } finally {
    span.end();
  }
});
```

**Check your understanding.**

1. Which span is outermost? `summarize_issues`. It holds the SDK span, and the SDK span holds the Claude API span.
2. Why is `span.end()` in `finally`? That block runs whether the awaited call succeeds or throws, so the span ends in both cases.